Company 101, the company background on pages 6-17 of a report made with Anthropic's initiating-coverage skill, places some charts early in their topic. Products & Services, Industry Overview and Competitive Landscape each get a chart right after the first paragraph, with the remaining paragraphs following it. Industry Overview then closes with a second chart on industry trends (`chart_11_industry_trends.png`), and Competitive Landscape closes with one on market share (`chart_17_market_share.png`).